**Q: We have `disableWorkflows` turned on, so I assumed `/ultrareview` and Code Review wouldn't run at all. Why are pull requests still being reviewed?**

That assumption is out of date. Claude Code 2.1.285 (September 29, 2026) changed Code Review's pull request reviews and the `/ultrareview` command to run even when `disableWorkflows` is on.

There is one exception. Reviews do not get this pass when the machine running the review has `disableWorkflows` set by its own administrator, through MDM or the managed-settings file. What counts is therefore who set `disableWorkflows` and on which machine. If your reviews are running, look at whether the reviewing machine's own administrator set it through one of those two routes.